**State accessors on the thread helper**

`thread.previous_message_id` tells you which response `id` the next turn continues from, and `thread.messages` gives the entire conversation. Both belong to the Claude SDK helper for message threads, a beta feature where each continue request names the previous response instead of resending history.

| SDK | Next turn continues from | Conversation |
| --- | --- | --- |
| Python, Ruby | `thread.previous_message_id` | `thread.messages` |
| TypeScript | `thread.previousMessageId` | `thread.messages` |
| C# | `thread.PreviousMessageID` | `thread.Messages` |
| Go | `thread.PreviousMessageID()` | `thread.Messages()` |
| Java | `thread.previousMessageId()` | `thread.messages()` |
| PHP | `$thread->previousMessageId()` | `$thread->messages()` |